**How to make an effort level in Claude Code last, or keep it temporary**

The effort level sets how much Claude reasons, and how long your choice survives depends on where and how you make it.

**Save a level for one model.** In an interactive session on your machine, open the `/effort` slider or the `/model` picker, choose `low`, `medium`, `high`, or `xhigh`, and press `Enter`. Typing the level directly saves it too:

```
/effort high
```

The value goes under the `modelSettings` key in your user settings. It is stored per model, so every model retains a saved level of its own.

**Try a level once.** In the same slider or picker, confirm with `s` instead of `Enter`. The level then covers the current session only. The `s` key needs Claude Code v2.1.257 or later.

**Keep `max`.** Selecting `max` inside a session lasts for that session alone. For `max` across sessions, set `CLAUDE_CODE_EFFORT_LEVEL=max` in your environment.

**Set one default for all models.** Put a top-level key in project, local, or managed settings, or in the settings given to the `--settings` flag:

```json
{
  "effortLevel": "high"
}
```

The user settings file is the wrong place for this key on recent models, because Claude Code disregards it there for Opus 5.5, Sonnet 5.5, Haiku 5.5, Fable 5.2, and newer models.

**Expect session-only behavior in two more cases.** A level chosen from the effort control on a phone or browser connected through Remote Control isn't carried to later sessions, and neither is one set with `/effort` during a `-p` run.